# Troubleshooting: where did my "don't ask again" approval go in Claude Code?

**Symptom.** Claude asked permission to run a Bash command, you answered "Yes, and don't ask again", and now you want to find the saved rule, or the rule isn't matching the paths you expected.

**What was saved.** That answer makes Claude Code record the approval as an `allow` rule in `.claude/settings.local.json`, your personal settings file for one project.

**Check 1: look at the repository root.** When Claude Code starts in a subdirectory of a git repository, the local file it reads and writes is the one at the repository root, and the approval covers the whole repository. In a worktree, the file is at the root of the main checkout.

**Check 2: see whether an exception applies.** The local file stays alongside the shared `.claude/settings.json` instead of at the root in any of these cases:

- You are outside a git repository.
- The repository root is your home directory.
- You are on Windows.
- Your user doesn't own the repository root, or its `.git` or `.claude` entry.

**Check 3: search for an older copy.** Before v2.1.211, Claude Code saved the file in the directory where you started it. A second `.claude/settings.local.json` may still be there, and its rules can still apply. Where both files set the same single-value key, such as `model`, the root file's value is the one used for most such keys.

**Check 4: reread the paths.** Storing the file at the root doesn't make its paths root-relative. A permission rule beginning with `/`, or a relative sandbox path, anchors at the session's primary working directory.